The owner of a language-tutoring app wants a weekly chart of how many tokens the tutor consumed each day. The tutor's Claude API traffic runs in one workspace (a separate area for API usage inside a Claude Platform organization), so the developer can query the Usage and Cost Analytics API for it. In the Anthropic Python SDK, the call sits under the `beta` namespace:

```python
import anthropic

client = anthropic.Anthropic()

rows = client.beta.organization.analytics.usage.list(
    starting_at="2026-09-01T00:00:00Z",
    ending_at="2026-09-08T00:00:00Z",
    time_bucket_width="1d",
    workspace_ids=["wrkspc_01JwQvzr7rXLA5AGx3HKfFUJ"],
    group_by=["workspace_id"],
)

for row in rows:
    print(f"{row.starting_at} {row.group.workspace_id}: {row.usage.total_tokens}")
```

The two timestamps set the week to cover. Passing `"1d"` as `time_bucket_width` gives daily buckets, `workspace_ids` selects the tutor's workspace, and `group_by` splits results by workspace. On each row, `row.starting_at` supplies the chart's date, `row.group.workspace_id` names the workspace, and `row.usage.total_tokens` supplies the value to plot.